diligence-issue-extraction, a skill in the corporate-legal plugin of Anthropic's claude-for-legal repository, lists several phrases that should bring it into use: "review the data room", "extract issues from [folder]", "diligence review" and "what's in the VDR". It also applies when a user simply points at documents in the virtual data room (VDR). The skill explains its purpose with an illustration: a VDR holds 2,000 documents, and somewhere among them are the 30 that matter for the deal.